**`budget_reached` does not stop all threads in lockstep**

`budget_reached` is the `stop_reason` on a `session.thread_status_idle` event when a thread pauses at the shared budget of a Claude Managed Agents (beta) multiagent session. The cap is common to all threads, yet the pauses are independent: each thread stops on its own as the cap is reached. One thread can already be paused while another is finishing its in-flight request. The first such event tells a client about the thread in its `session_thread_id`, and other threads may not have paused yet.